A chess coaching app built on Claude is mid-tuning when a new teammate tidies up the grading script. Browsing the project's state file, she spots a value that appears tied to the eval code and considers updating it herself.

She should leave it alone. In Claude Platform's hill-climbing workflow (`/claude-api hillclimb`), which reruns a fixed eval after each change to an app, `_state.json` has two neighbouring entries for the harness, the code that runs and grades the eval:

```json
{ "harness_paths": ["eval/run-eval.mjs", "eval/grade.mjs"],
  "harness_sha": "...written by the runner on --approve-harness; never edit by hand..." }
```

`harness_paths` lists the harness files. `harness_sha` is written only by the eval runner, when it is run with `--approve-harness`, and it must never be edited by hand. To get a new value recorded, she runs the runner with that flag.